Priya runs communications for a mid-sized logistics firm. The company has a recognizable way of writing, but nobody has ever put it down as rules, and she cannot say whether a draft written with AI sounds like the company or not. She needs to find the style, record it, and check new work against it.

Brand Voice, a plugin listed in the Claude marketplace on claude.com, is described as covering those three steps. It discovers a company's brand voice from existing documents and conversations. It generates enforceable guidelines. It then validates AI-generated content against the established tone and positioning. Because it starts from material the firm already has, Priya's existing documents and conversations are the input. The marketplace page for Brand Voice carries an "Add to Claude" link.